Structural failures in `/claude-api hillclimb` are eval cases that a Claude-powered app loses because of how the tuned artifact is laid out, for example when content is present and the model does not reach it. Their remedy is reorganization. Facts duplicated in several places are consolidated into one table, a monolithic file is split, and the routing that leads the model to content is fixed. Adding more of the unreached content is the move to avoid for this bucket.